An administrator who has set up in-app sign-in to Google Cloud or Microsoft Foundry in the Enterprise Admin Console can verify that it worked for a given developer by reading one row of that developer's Claude Code output. Organizations on in-app Google or Workforce Identity sign-in look at the **Google Cloud sign-in** row, and organizations on in-app Entra ID sign-in look at the **Microsoft Foundry sign-in** row. Both rows come from `/status`, which the developer runs inside Claude Code.